A computational biologist named Tomás signs in to AWS from inside Claude Desktop on 3P on his laptop, then wants a Code session over SSH on the lab's headless Linux server. The server has no browser, so he isn't sure how it could ever log in to AWS.

His organization has set `inferenceBedrockSsoRoleName`, the key naming the IAM Identity Center permission set that lets users run Claude in the configured AWS account. In that setup, Code sessions over SSH to a Linux or macOS host sign in with an AWS profile belonging to the host, one that uses the same account and role.

Each user creates that profile on the host personally. Tomás runs this on the server:

```
aws configure sso --use-device-code
```

The command needs no browser on the host. He sets the profile up with the account and role that his organization configured for Claude Desktop.